**Q: One of my custom tools takes ages, and while it runs my Python client ignores everything else the agent asks for. It's a Claude Managed Agents session created with `async_tools={"type": "enabled"}`. How should the program be structured?**

Split it into one event loop and background threads. The loop reads events and dispatches them, and does nothing slow itself. Each approval decision and each custom tool execution gets its own `threading.Thread`, which sends its own reply through `client.beta.sessions.events.send`.

```python
if event.evaluated_permission == "ask":
    threading.Thread(target=confirm, args=(event,), daemon=True).start()
elif event.evaluated_permission == "allow" and event.type == "agent.custom_tool_use":
    threading.Thread(target=run, args=(event,)).start()
```

Here `confirm` and `run` are your functions: one sends a `user.tool_confirmation`, the other runs the tool and sends a `user.custom_tool_result`. With async tools the agent keeps working while calls run, so several threads can be active at once. Guard any state that your tools share.